**Which event to listen for: a decision guide for the Zoom Video SDK for Web**

A developer who knows what the interface must react to can work backward to the event. The choices here rest on the event-handling guide in the partner-built Zoom plugin, published in Anthropic's knowledge-work-plugins GitHub repository.

**If the browser may stop audio from starting by itself,** listen for `auto-play-audio-failed`. Autoplay blocking is a possibility that the guide tells applications to handle, and its sample handler logs "Auto-play blocked - show enable audio button".

**If a departed participant's video needs removing,** use `user-removed`. The guide's instruction is to clean up at that moment by detaching the video of whoever left, which its code does with `stream.detachVideo(user.userId)`.

**If the interface shows whether the user's own video is being captured,** choose `video-capturing-change`, which fires when the local capture state changes.

**If the layout depends on resolution,** choose `video-dimension-change`. A change in video resolution is its trigger.

**If device menus must stay current,** subscribe to `device-change`, which fires when a device is added or removed. The guide's example refreshes the lists through the application's own update functions:

```javascript
client.on('device-change', () => {
  updateCameraList(stream.getCameraList());
  updateMicList(stream.getMicList());
  updateSpeakerList(stream.getSpeakerList());
});
```

**If users should be warned about a poor network,** subscribe to `network-quality-change`, which fires when network quality changes. Its payload carries `userId`, `type` and `level`, and the guide's example shows a warning when `level <= 2`.